**Skills API and Files API: both absent on Amazon Bedrock**

The Skills API and the Files API don't exist in Claude Managed Agents on Amazon Bedrock (beta), and no prebuilt skills are offered either. A skill on Bedrock is a folder in the sandbox where the tools run. For files, a new session names files and folders in that sandbox. Amazon S3 is a second location in both cases, but only with Amazon Bedrock AgentCore Runtime: skill folders can be in S3, and a new session can name files and folders in S3 buckets.